The regulatory-legal cold-start-interview skill in Anthropic's claude-for-legal repository calls what the user's company does "the single most important context." It explains that the playbooks of a SaaS vendor, a hardware distributor and a services firm are completely different, and that the answer shows which regulators are plausibly on the watchlist. Users can paste a link to the company website, "about" page, Wikipedia article or latest 10-K. They can also give one sentence on what they sell, to whom, and how: direct sales, channel, marketplace or subscription.